Each message sent to a city's pothole-reporting line has to become a work order, so the developer made Claude Opus 5 use the order-filing tool on every request. Claude Fable 5.2 answers the same request with a 400 error.

The cause is forced tool choice, meaning `tool_choice` set to `any` or `tool`. Claude Opus 5 accepts both values and Claude Fable 5.2 rejects both. There are two replacements. One sets `tool_choice` to `auto`, adds an explicit instruction such as "File a work order for each report using the tool," and marks the tool `strict: true`. The other switches to JSON outputs through `output_config.format`.

An organization with customer-managed encryption keys can't use strict tool use or JSON outputs with Claude Fable 5.2. There, keep `auto` and the instruction, and validate the tool input in your code.